Asking a Managed Agent a question from the terminal means posting a `user.message` event, with the text wrapped in a content block of type `text`, to a specific session. In the "Agents that remember" workshop, the recall question goes to the session stored in `$SES_B`:

```bash
ant beta:sessions:events send --session-id "$SES_B" \
  --event '{"type":"user.message","content":[{"type":"text","text":"What features did they announce at the CMA talk? Give me the go link for my notes."}]}'
```

The preview `ant` CLI handles this through `ant beta:sessions:events send`.